**Q: Analysis delegate in the anthropics/commerce-agents merchant agent runs SQL. What constrains it?**

Several layers do. Before the backend runs a query, `check_analysis_sql` refuses anything other than one SELECT without comments. The backend itself owns the read-only role and the merchant scoping, so those two are the responsibility of your backend implementation.

Each query is bounded by `analysis_query_timeout_s` and by `cap_analysis_table`, which applies `max_analysis_rows` and `max_analysis_table_chars`. The run as a whole is bounded by `analysis_timeout_s`, `max_analysis_iterations` and `max_delegate_calls_per_turn`. The delegate these limits apply to is `run_analysis`, registered by `enable_analysis`, which is off by default.